Tool definitions can be part of what gets measured before a Claude API call. In the Python SDK code below, a client tool named `get_weather` with one required string property, `location`, is counted alongside a weather question, and the estimate on `claude-opus-5-6` is `{ "input_tokens": 403 }`. The definition reaches the count through the `tools` argument of `client.messages.count_tokens`.

```python
weather_tool = {
    "name": "get_weather",
    "description": "Get the current weather in a given location",
    "input_schema": {
        "type": "object",
        "properties": {
            "location": {
                "type": "string",
                "description": "The city and state, e.g. San Francisco, CA",
            }
        },
        "required": ["location"],
    },
}

client = anthropic.Anthropic()
response = client.messages.count_tokens(
    model="claude-opus-5-6",
    tools=[weather_tool],
    messages=[{"role": "user", "content": "What's the weather like in San Francisco?"}],
)
print(response.json())
```